John Wang, co-founder of the support operations company Assembled, argued in Anthropic's case study that AI changes human support work without replacing the people. "Even the leading AI companies still use human agents for their own support," he said. "The key insight isn't replacing humans, but transforming how they work." He named three areas of focus for Assembled, whose Assist product uses Claude: identifying which tasks AI should handle, how to escalate effectively, and where human expertise adds the most value.